Look at the reach of each resource in a configuration before granting access for Terraform on Claude Models on Google Cloud (Anthropic managed). The Anthropic Terraform provider authenticates there with Application Default Credentials, and the underlying account always needs an IAM role on the project. If the configuration includes something that acts on your whole organization, such as `anthropic_external_key` or `anthropic_workspace`, the role it calls for is `roles/claude.admin`.